**My code reads `entry.action == "allow"` and `entry.hosts` on Claude Tag Bundle Domains and neither works. Aren't those flat fields?**

They're nested. In the example response of List Bundle Domains, a beta organization endpoint of the Claude API, `action` is an object with a `type` key, and the hosts sit inside a `match` object:

```json
"action": { "type": "allow" },
"match": {
  "condition": null,
  "hosts": ["example.com"],
  "methods": ["GET", "HEAD", "OPTIONS"],
  "path_patterns": ["^/docs(/|$)"],
  "ports": [443]
}
```

Compare `action.type` instead of `action`, and read `match.hosts` instead of `hosts`. The `match` object in that example has five keys: `condition`, `hosts`, `methods`, `path_patterns` and `ports`.